The `model` object sits inside a thread's `agent` object in the sample response of List Session Threads, an endpoint of the Claude API's beta Managed Agents API on Amazon Bedrock. It has four fields: `id`, `effort`, `inference_geo` and `speed`. The `effort` field is itself an object with a `type`, while the other three are strings in the sample.

```json
"model": {
  "id": "us.anthropic.claude-sonnet-5-5",
  "effort": {
    "type": "low"
  },
  "inference_geo": "inference_geo",
  "speed": "standard"
}
```